The head of a research lab noticed that the organization's Claude bill rose and wants to see consumption and cost broken out by person. Her administrator, Jonas, writes TypeScript. The fitting tools are the user-level reports in the beta organization analytics resource of the Anthropic TypeScript SDK.

`client.beta.organization.analytics.userUsageReport.list({ ...params })` sends GET /v1/organizations/analytics/user_usage_report and gives back a `BetaAnalyticsUsageUsersItemsReportPageCursor`. Its counterpart for cost, `client.beta.organization.analytics.userCostReport.list({ ...params })`, sends GET /v1/organizations/analytics/user_cost_report and gives back a `BetaAnalyticsCostUsersItemsReportPageCursor`. Each of these page-cursor types is a paged list of results.

```typescript
// client: Anthropic TypeScript SDK client; params: request parameters
const userUsage = await client.beta.organization.analytics.userUsageReport.list({ ...params });
const userCost = await client.beta.organization.analytics.userCostReport.list({ ...params });
```

Jonas needs the `user` prefix in both names. Without it, `usageReport` and `costReport` return time-bucket reports, and `analytics.users.list` returns `BetaAnalyticsUserActivitiesPageCursor`.